# Code review: automatic caching on a prompt that ends with a timestamp

The change under review adds prompt caching to a Claude Messages API call made with the Python SDK. Here `static_blocks` is a list of five unchanging system text blocks, and each call is an independent request.

```python
response = client.messages.create(
    model="claude-opus-5-6",
    max_tokens=1024,
    cache_control={"type": "ephemeral"},
    system=static_blocks,
    messages=[{"role": "user", "content": f"{timestamp}\n{question}"}],
)
```

**Review comment.** The top-level `cache_control` field turns on automatic caching, which sets the cache breakpoint on the last cacheable block. In this request, that's the sixth block, with the timestamp and question. A cache entry is a cumulative hash of everything up to and including the breakpoint block, so any change at or before that block produces a new hash. The timestamp guarantees such a change on every call.

Hand-marking the sixth block would fail identically. Entries exist only where a breakpoint wrote them, and none was written at blocks 1 through 5. Each request would pay for a cache write and never be served a read.

**Requested change.** Drop the top-level field and mark the fifth block explicitly:

```python
static_blocks[4]["cache_control"] = {"type": "ephemeral"}

response = client.messages.create(
    model="claude-opus-5-6",
    max_tokens=1024,
    system=static_blocks,
    messages=[{"role": "user", "content": f"{timestamp}\n{question}"}],
)
```

The hash at block 5 now excludes the timestamp, so requests after the first read the cached system prefix. The placement rule is to choose the last block whose prefix is identical across all requests meant to share the cache. With a varying suffix such as a timestamp, per-request context or the incoming message, that block is the end of the static prefix.